Dmitri, a budget analyst, has been downloading spreadsheets from Microsoft 365 and pasting the contents into Claude by hand. He hears that his administrator has finished the Microsoft 365 setup, and he wonders whether he has anything left to do and whether Claude will see the same material for him as for his division chief.

In Claude for Government, the Microsoft 365 connector is what lets Claude reach that service, and the last step belongs to each member. After the administrator saves the setup, Dmitri connects Microsoft 365 in Claude Desktop with his own work account.

Claude reaches only what each member can already open. A workbook that Dmitri can open is within reach when he uses Claude. One that only his division chief can open is not, because the connection runs on Dmitri's account.